Reading from the inside out, a Java request for a Claude Managed Agents (beta) environment starts with network rules, wraps them in a cloud configuration, and wraps that in the named create request. The Anthropic Java SDK gives each layer a class: `BetaLimitedNetworkParams` innermost, `BetaCloudConfigParams` around it through `.networking(...)`, and `EnvironmentCreateParams` outermost with `.name(...)` and `.config(...)`.

```java
var network = BetaLimitedNetworkParams.builder()
    .allowPackageManagers(true)
    .allowMcpServers(true)
    .build();
var cloud = BetaCloudConfigParams.builder().networking(network).build();
var params = EnvironmentCreateParams.builder()
    .name("my-dev-env")
    .config(cloud)
    .build();
```

Their shared package is `com.anthropic.models.beta.environments`.